**Choosing an exit problem that discriminates**

If a student with a lesson's primary anticipated misconception could still answer the closing problem correctly, that problem is an affirming instance and needs replacing. The discriminating alternative is one this student gets wrong: the not-X case when the lesson separates X from not-X, for example. Checking a candidate math exit ticket against that imagined student is what the `k12-lesson-plan-creation` skill, in Anthropic's k12-teacher-skills repository, calls the misconception test.